Whether a model supports web search or code execution became part of model capabilities in the Anthropic TypeScript SDK on 2026-10-07, with version 0.132.0. The thinking types listed in those capabilities gained `disabled` that day and `between_tools` on 2026-10-15, in version 0.135.0. Filtering models by lifecycle stage, and reading lifecycle stage fields, also dates from 0.132.0 on the `/v1/models` endpoint, as does the `line` addition to model objects.